A bakery chain runs one production helper for the day crew and another for the night crew. The developer keeps a shared block of settings that already includes a name, and wonders which name survives if a different one is typed on the command line.

The `ant` CLI combines the two inputs. When a command gets both flags and a JSON or YAML document on stdin, it merges them, and a flag takes precedence over the same field in the document. With the beta agents resource:

```bash
ant beta:agents create --name "Night Crew Helper" <<'YAML'
name: Day Crew Helper
model: claude-opus-5-6
tools:
  - type: agent_toolset_20260401
YAML
```

The request uses `Night Crew Helper` as the name and takes the other fields from the document. Nothing in the document is dropped for lack of a flag: `ant` sends every field, including nested ones that no flag matches.